# Four surprises from a test round, with causes

Testers of a Swift note-taking app filed the reports below. The app reaches Claude through Apple's Foundation Models framework using Claude for Foundation Models, a package in beta on iOS 27, macOS 27, visionOS 27 and watchOS 27.

**"The streamed answer repeats itself."** The code appended each element of `streamResponse(to:)` to the text on screen. Elements are cumulative, so each one already contains everything before it. Replace the text instead:

```swift
for try await partial in stream {
  displayed = partial.content
}
```

**"Asking for a typed summary throws `unsupportedGenerationGuide`."** A request with `generating:` and a `@Generable` type needs a model whose capabilities include structured output. Every compiled-in `ClaudeModel` constant has it, so look for a model declared by hand for an ID that isn't compiled in. The package throws `LanguageModelError.unsupportedGenerationGuide` in this case and does not degrade silently.

**"A very long note fails, but the `.contextSizeExceeded` branch never runs."** That case is raised in two situations only: the request exceeds the API's size limit (HTTP 413), or an invalid request's error message contains the word `context`. The usual error for an overlong prompt is not mapped to it. It arrives among the other API errors, whose type the package keeps non-public.

**"We can't match that error by type."** Invalid requests and permission errors land in the general `catch`, where `localizedDescription` gives the API's message. Authentication failures are distinct: `ClaudeError.missingCredential`, or `ClaudeError.attestationFailed` under App Attest.

```swift
do {
  let response = try await session.respond(to: prompt)
  print(response.content)
} catch ClaudeError.missingCredential {
  // Prompt for a Developer API key.
} catch let error as LanguageModelError {
  // Includes .contextSizeExceeded.
} catch {
  print(error.localizedDescription)
}
```